AI Fluency for Scientists is a course on Claude Academy, and it is currently labeled beta. It is a structured program that teaches learners how to approach their work in an AI-fluent way. The course moves through six parts, starting with planning how to collaborate with an AI and ending with a personal benchmark for judging new models on the learner's own tasks.